Nightly report generation for a farm-equipment dealer network broke after a template change. The job calls Claude on Amazon Bedrock with an earlier Python SDK on `bedrock-runtime`, adding each dealer's user profile ID (the identifier attributing a request to that end customer) to the request body:

```python
extra_body={"user_profile_id": dealer_profile_id}
```

The template bug left `dealer_profile_id` holding an unfilled placeholder string, and the calls came back with a `400`.

On the requests that can carry a user profile ID, Amazon Bedrock rejects a malformed ID with a `400`. The developer should fix the variable so it holds the ID of a profile the company created, and leave the rest of the body unchanged, since the SDK builds the URL from the body's `model` and, when streaming, `stream: true`. A well-formed but wrong ID might not trigger an error, because success on Bedrock doesn't confirm a match.